`/ship` followed by a repository page's address connects a self-hosted GitLab or Bitbucket Data Center server in the Claude Code CLI:

```
/ship https://git.example.com/team/app
```

Get your change ready before typing it, because the command continues to the commit and push. When Claude Code asks about your server, select **Yes**; the preselected answer skips the commit and push that `/ship` would otherwise do. Use only a server you trust, as it will receive your saved password or token. This doesn't work with a Claude API key, a cloud provider, a Claude apps gateway, or a HIPAA-ready organization.